**Q: I've checked that my MCP server's tools return the right output for good and bad inputs. That's pretty much full test coverage, isn't it?**

That covers one area out of five. The best practices reference in the mcp-builder skill (anthropics/skills repository) says comprehensive testing of an MCP server should include all of these:

- **Functional testing** verifies correct execution with valid and invalid inputs, which is the part you have done.
- **Integration testing** exercises interaction with external systems.
- **Security testing** validates auth, input sanitization and rate limiting.
- **Performance testing** checks behavior under load and timeouts.
- **Error handling** tests ensure proper error reporting and cleanup.